**Claude needs to attach a PDF to a web form. What's the checklist?** *First time using the Python SDK's browser toolset.*

Uploads in the beta browser toolset need four things: a driver class that implements `file_upload`, the member enabled in `configs`, a `confirm` approval callable, and a `file_policy` (TypeScript: `filePolicy`).

```python
from anthropic.tools.browser import BetaLocalFilePolicy

browser = MyBrowser(  # your driver, implementing file_upload
    backend,
    configs={"file_upload": {"enabled": True}},
    confirm=confirm,  # your approval callable
    file_policy=BetaLocalFilePolicy(
        upload_roots=["/task/uploads"],
        download_dir="/task/downloads",
        expose_download_paths=False,
    ),
)
```

A missing `confirm` causes a configuration error in the constructor. A missing file policy makes the SDK refuse every upload that gives a path or a document ID. `BetaLocalFilePolicy` checks paths on the filesystem of the process running the SDK, so it protects only a browser sharing that filesystem, not a remote one.